A price comparison agent for a garden supply shop fails with status 403, and the error names a specific host as blocked. The agent runs on Claude Managed Agents (beta, header `managed-agents-2026-04-01`) in a cloud sandbox with `limited` networking. Its developer has heard that errors in such sandboxes mean relocating Claude API calls, and wonders whether a rewrite is ahead.

Reading the message settles it. A 403 that names a blocked host is a different error from the Claude API sandbox-restriction errors, such as `Access restricted by network policy. Contact IT Administrator.` Those restriction errors come from the Claude API and are fixed by moving calls out of the sandbox. For a named blocked host, the step is to check which hosts the environment's networking configuration allows.